A night-shift hospital IT technician named Kofi wanted to hear what Anthropic and its guests had to say at their San Francisco event for builders, but he slept through the day it happened and lives on another continent. He wonders whether he has any way to catch up.

He does. After Code with Claude San Francisco ended on May 6, 2026, Anthropic made 19 recordings of the talks available on the event page at claude.com/code-with-claude/san-francisco. The page invites visitors to "Watch the recordings and catch everything you missed." Kofi opens it, goes to the "Watch recordings" area, and picks a track to watch. He should not mistake the first list for the whole collection: the page's counter reads "Showing 9 of 19 recordings," so ten more exist beyond the nine displayed at first.